**Recommended directory result for `view`**

`view` with a directory `path` asks your Claude API memory tool handler for a listing. The recommended result has a header and then one entry per line: a human-readable size such as `5.5K` or `1.2M`, a tab character (written `\t` below), and the path.

```text
Here're the files and directories up to 2 levels deep in {path}, excluding hidden items and node_modules:
{size}\t{path}
{size}\t{path}/{filename1}
{size}\t{path}/{filename2}
```

Descend no more than 2 levels. Omit `node_modules` and hidden items, meaning files that start with `.`.